Helping internal teams understand and use data assets is the purpose of a data governance system described in an Anthropic case study. Where datasets in an enterprise data platform carry only sparse metadata, the system takes that metadata as its starting point and uses Claude to write comprehensive dataset descriptions. The company that runs it for its own teams is Cox Automotive, the automotive services and technology provider.